Analysts, lawyers, account executives, product managers and marketers gained a desktop version of a capability that developers already had at the command line through Claude Code: delegating work to an agent. According to Anthropic's guide "Deploying Claude across your organization," this happened in 2026, and the product that brought the capability to these and other non-developers is Claude Cowork.